**Formula for one case's cost in an eval hill-climb?**

Take that case's row in `results.jsonl` and price its `usage` at the rates for its `model`. If the row also has `judge_model` and `judge_usage`, for a model that graded the output, add that product too. A row excerpt:

```json
{ "prompt_id": "case_17", "rep": 0,
  "model": "claude-opus-5-6",
  "usage": {"input_tokens": 1200, "output_tokens": 480} }
```

For this to work in the `/claude-api hillclimb` loop, which repeatedly changes a Claude app and reruns a fixed eval, fill `model` from the API response and not from your config. Each row is then priced by the model that served it, so swapping models between rounds can't carry a stale rate into `cost_usd`.